Dana's nightly export of her Anthropic organization's token issuers always stops after the first batch. She planned to add a counter and request page 2, page 3 and so on.

List Federation Issuers (`GET /v1/organizations/federation_issuers`, a beta organization endpoint of the Claude API) paginates with a cursor instead. Each response includes `next_page`, an opaque cursor, meaning a string to hand back as received. Dana passes that value as the optional `page` query parameter of her next request:

```
GET /v1/organizations/federation_issuers?page=<next_page value from the previous response>
```

The first request can omit `page`. Her loop repeats until `next_page` is null, which signals that there are no more results. The export job must authenticate with an OAuth access token that has the `org:admin` scope, since this endpoint does not accept Admin API keys.